**Design note: where data ends up with the Microsoft 365 connector for Claude**

With a work or school account, content fetched through the Microsoft 365 connector can end up in three places, each with its own lifetime.

*The request.* Documents and other content are retrieved only during active queries. Every request creates a fresh data flow, which is cleaned up once the response is returned.

*The stored chat.* Tool call results, meaning the data that the connector's tools return to Claude, are retained when they're part of a stored chat. The user who requested the chat can view them along with Claude's response. Anyone else shared on the chat sees only the response, although members of the organization may be able to open Microsoft 365 files that Claude gave the user there.

*The saved copy.* For some files and email attachments, Claude can request the original and save a copy in the cloud environment or on the computer where it's running. This capability is rolling out gradually and isn't available to every organization. Request cleanup doesn't remove such a copy. Because the copy sits outside Microsoft 365, it isn't affected when someone changes a data loss prevention (DLP) policy, a retention policy, or a person's access, or deletes the original. If the organization uses inference hooks, a hook sees the saved file's name and path but not its contents; it can then see text that Claude reads from the file.

Two settings don't prevent saving. Claude can save a copy while "File downloads from connectors" is off. Cowork in the cloud is off by default on Enterprise plans, yet Claude can still save to another cloud environment or to the computer it's running on.